# Tracing values: from EKS configuration to the token the Claude API receives

With Workload Identity Federation (WIF) on EKS, a pod presents a projected JSON Web Token (JWT) to Anthropic. Most of its claims trace back to something configured on the cluster.

```json
{
  "iss": "https://oidc.eks.us-west-2.amazonaws.com/id/6FA42E7BFDE8549CB...",
  "sub": "system:serviceaccount:inference:inference-worker",
  "aud": ["https://api.anthropic.com"],
  "kubernetes.io": {
    "namespace": "inference",
    "serviceaccount": { "name": "inference-worker", "uid": "..." }
  },
  "exp": 1775524120,
  "iat": 1775523520,
  "jti": "..."
}
```

**`iss`** names the cluster's OIDC issuer, which signs the token and differs for every cluster. Retrieve it with `aws eks describe-cluster --name <cluster-name> --query "cluster.identity.oidc.issuer" --output text` and register the URL with Anthropic as a federation issuer.

**`sub`** follows `system:serviceaccount:<namespace>:<service-account-name>`. Here it reflects a ServiceAccount called `inference-worker` in namespace `inference`, annotated with `eks.amazonaws.com/role-arn` and selected in the Pod by `serviceAccountName: inference-worker`. The `kubernetes.io` claim repeats the namespace and name and adds the `uid`.

**`aud`** is set by the projection in the Pod's volume:

```yaml
volumes:
  - name: anthropic-token
    projected:
      sources:
        - serviceAccountToken:
            audience: https://api.anthropic.com
            expirationSeconds: 600
            path: token
```

In the sample, `exp` falls 600 seconds after `iat`, the same figure as `expirationSeconds`.

The file location traces the same way. The container mounts `anthropic-token` at `/var/run/secrets/anthropic.com` with `readOnly: true`, which puts the token at `/var/run/secrets/anthropic.com/token`, the value of `ANTHROPIC_IDENTITY_TOKEN_FILE`.

Environment variables carry the Anthropic-side IDs: `ANTHROPIC_FEDERATION_RULE_ID` (`fdrl_...`), `ANTHROPIC_ORGANIZATION_ID` (a UUID) and `ANTHROPIC_SERVICE_ACCOUNT_ID` (`svac_...`). A rule that covers multiple workspaces also makes `ANTHROPIC_WORKSPACE_ID` (`wrkspc_...`) required.